# Incident review: healthy thinking requests canceled as stalled

This review of an illustrative incident concerns a Python service that streamed Claude Opus 5.6 from the Claude API and canceled requests that were still thinking.

**First cause: the watchdog measured the wrong thing.** The service sent the `thinking-token-count-2026-05-13` header (beta), which puts an approximate reasoning token count, `estimated_tokens`, on `thinking_delta` events. Its loop over parsed events looked like this:

```python
for event in events:
    delta = event.get("delta", {})
    if delta.get("thinking") or delta.get("estimated_tokens"):
        last_activity = time.monotonic()
```

Neither condition is a reliable heartbeat. The spacing of estimates is irregular, and a lull says nothing about a stall. Text can also be absent while Claude thinks, when the API sustains the stream with textless events such as empty `thinking_delta` events. The fix restarts the timer on every event:

```python
for event in events:
    last_activity = time.monotonic()
```

Raising the timeout is the other valid fix.

**Second cause: the gateway removed the heartbeat.** A batch worker reached Claude through the LiteLLM gateway's `/chat/completions` route. It displayed no summaries, so the team had considered it safe. LiteLLM's OpenAI-format routes drop the empty events, however, and long thinking can run into a timeout regardless of what the app shows. Resetting on every event did not help, since those events never arrived.

**Resolution.** The worker moved to LiteLLM's `/v1/messages` route. Two alternatives would also have worked: a higher client timeout, or, on a LiteLLM proxy, `sse_keepalive_ping_interval_seconds` set to `15` under `litellm_settings` in the proxy's configuration file.